To gauge how much a member works in Cowork, a Claude Enterprise organization can call List User Activity (`GET /v1/organizations/analytics/users`) with a `read:analytics` key and look at sessions, messages and skills. Separate sessions are tallied in `distinct_session_count`, sent messages in `message_count`, every skill invocation in `skills_used_count`, and different skills in `distinct_skills_used_count`, all under `cowork_metrics`. The two fields beginning with `distinct_` are estimates over a date range, typically within 2%, and turn null on aggregated rows whose distinct count cannot be computed.